Prompts can accumulate instructions that patch model weaknesses and later act as anti-patterns, raising costs with frontier Claude models. To catch them in prompts, skills or tool descriptions, Anthropic added an audit to the claude-api skill. Its scope is everything in the working directory, from application code calling the Claude API to Claude Code configuration like CLAUDE.md or skills. A developer starts it in Claude Code with this command:

```
/claude-api prompt-audit
```